A GitHub Actions workflow that needs typed output from Claude Code for automation does not have to parse the whole execution log, as the sample PR review script in the `anthropics/claude-code-base-action` README does. The same README says to prefer another route for this purpose: add `--json-schema` to `claude_args`, the input that passes arguments directly to the Claude CLI, and then read the result from the Claude Code Base Action step's `structured_output`. For a step whose id is `code-review`, the reference is:

```
steps.code-review.outputs.structured_output
```